The Mollie MCP server, which the Claude marketplace lists as a toolkit that lets AI agents use the Mollie API, has tools named for balances, settlements and invoices. The balance tools include `GetBalance` and `GetBalanceReport`. The settlement tools include `GetNextSettlement` and `GetOpenSettlement`. For invoices, the listing shows `GetInvoice` and `CreateSalesInvoice`.